**Q: I read that Anthropic's agents do their security check as the last step before opening a pull request. Is that still when it happens?**

That was the starting point, but the timing changed. Anthropic's security team began with a CLAUDE.md file that told the agent to run the `/security-review` command as a final step before opening a pull request. According to Deputy CISO Jason Clinton's July 21, 2026 article, these reviews had by then moved to taking place while Claude generates the code. Once a security guidance plugin is installed, Claude reviews the conversation and the code as it goes. It suggests security improvements and addresses common vulnerabilities in the same session in which it generates the code.